**Share state methods and ShareStatus (Zoom Video SDK for Web)**

`getShareStatus()` returns a `ShareStatus`, an enum whose string values are `'Sharing'`, `'Paused'` and `'End'`. It sits on `Stream`, the media object of the Zoom Video SDK for Web, beside `getActiveShareUserId()`, which returns the sharer's user ID as a number, and `getShareUserList()`, which returns the sharers as `Participant[]`. `setSharePrivilege(privilege)` sets the share privilege, and `lockShare(isLocked)` locks sharing and is a host method.

```typescript
enum ShareStatus {
  Sharing = 'Sharing',
  Paused = 'Paused',
  End = 'End'
}
```